**Q: Since upgrading our agent from Claude Fable 5 to Claude Fable 5.1, users say it "hangs" for minutes, and the last message only mentions the final step. Did something change?**

The default behavior did change. During long tool-calling turns, Claude Fable 5.1 writes fewer user-facing updates than Claude Fable 5 does. The gap becomes more pronounced at higher effort levels and in longer chains of tool calls. What your users describe matches both known symptoms: the agent goes quiet for minutes at a time, or its final message covers only the last step instead of the whole task. To address it, confirm that your client receives progress updates, remove prompt lines that suppress narration, and then ask for updates in the system prompt if you still want more.